**What happens when I dismiss a flagged session?**

*I'm an admin on self-hosted Claude Managed Agents. I assume "Dismiss session" just hides the item from my own view and that I can restore it later.*

Both assumptions are off. **Dismiss session** removes the risk detection flag for everyone in the workspace, and you can't undo a dismissal.

It has further effects. A dismissed session isn't emailed, and it doesn't count toward automatic pause, the option through which risk detection pauses an agent. The flag stays gone unless a later review flags that session again.

Since teammates lose the flag too, read the findings before you dismiss. The action is open to the `admin` role only, not to `developer` or `user`.